Wanting something to happen every single time in Claude Code, without requesting it, points to event-driven automation. Linting with ESLint whenever a file is edited is one such case. Claude Code can respond to a lifecycle event by launching any of five kinds of action: a subagent, a prompt, an MCP tool call, an HTTP request, or a script you wrote. The feature that ties the action to the event is a hook.